**Quick check: if I set `max_items = 0` on the Anthropic workspace rate limits data source, I still get everything, right?**

That's right. On the `anthropic_workspace_rate_limits` data source in the Anthropic Terraform provider, `max_items` is an optional Number that sets the maximum number of items to fetch. A value of 0 behaves like leaving the argument out: all items are fetched. To cap the result, give it another number. This configuration fetches at most 10 entries into the `items` list:

```hcl
variable "workspace_id" {
  type = string
}

data "anthropic_workspace_rate_limits" "capped" {
  workspace_id = var.workspace_id
  max_items    = 10
}
```